**I run engineering at a small company, and our product spins up custom agents for clients faster than my team could ever build them by hand. Someone told me Anthropic pointed to Cresta as an example for teams in that spot. Did I hear that right?**

You did. Anthropic's article of October 5, 2026, "How Cresta turned CX expertise into an agent builder on the Claude Agent SDK," describes Cresta's approach as a useful reference point for any team whose product deploys custom agents faster than its engineers can hand-build them. The article covers Conductor, Cresta's meta-agent, meaning an agent that builds other agents. The point it draws for teams like yours is that with agents or meta-agents, the work after the initial build is often the hardest part.